A CEO's view that AI was a technological shift comparable to the early internet led one leadership training provider to change direction in early 2023 and focus on AI upskilling. Greg Shove, who had begun exploring generative AI, recalled telling the team, "We'll be infusing AI into every aspect of our business." The company, originally founded to build "the business school of the future," is Section, the subject of an Anthropic customer case study.